**Weird: I sent Claude a huge document in the system message, yet `input_tokens` came back tiny. Where did the rest get counted?**

Look at `cache_creation_input_tokens`. When a Claude Messages API request places `cache_control` on the last block of the system message and that prefix hasn't been cached yet, the `usage` object splits the input three ways:

- `input_tokens` counts only the user message.
- `cache_creation_input_tokens` counts the whole system message, your document included, because it is being written to the cache.
- `cache_read_input_tokens` is 0, since a first request has nothing to hit.

So the small figure is just your question. In the Python SDK, `print(response.usage.model_dump_json())` shows all three fields together.